**So the extraction workers in clinical-note-extract look up the terminology codes and check ranges while they read each note?**

No, that work happens afterward and in a different place. In clinical-note-extract, a skill in Anthropic's experimental Claude for Healthcare plugin, the workers have no tools and return only what they read. Their output is limited to `value`, `span` (the verbatim text from the note), the three assertion axes (`presence`, `temporality` and `experiencer`), `unit` and `null_reason`.

Checking belongs to the validation pass, which runs in the calling session. That pass runs each field's `check`, such as a terminology lookup or a range, date or pattern check, and attaches the results.